After adding a team label to his company's Claude apps gateway, Tomasz checks the monitoring backend and finds no trace of it on any developer's data. He had written `telemetry.resource_attributes` into `gateway.yaml` and assumed that one key was enough.

Two other keys must be present before sessions pick up these fixed labels: `telemetry.forward_to`, the list of collectors the gateway relays telemetry to, and `listen.public_url`, the gateway's public URL. If either is missing, sessions don't get the labels.

Tomasz also has a version to check. Setting `telemetry.resource_attributes` needs Claude Code v2.1.281 or later, and the requirement covers each gateway replica, so upgrading only some of them is not sufficient. He brings all replicas up to that version, fills in both keys, and restarts, because the gateway reads its file only at startup.